**Oracle run: input, expected result, diagnosis**

An oracle run is the known-good test of a Claude API eval harness, the code around the model call.

- **Input:** the reference answers, or a variant that should score near 100%.
- **Path:** the whole pipeline.
- **Timing:** before the first full pass.
- **Expected result:** the oracle passes.

If the oracle does not pass, either the harness or the grader (the scoring function) is broken.